**Finance says some usage in our report has a blank project tag, and other rows still carry the old value. Where do I start looking?**

Begin with timing. Project tags on Claude Platform are in beta, and their Admin API endpoints need the header `ce-project-tags-2026-10-09`. If someone changed the project's tag recently, the report can still show the previous value or no value, so check it again later.

When the change isn't recent, look at three other causes:

- **The usage came before the tag:** Compare the dates of the affected rows with the time the tag was set.
- **The usage has no project:** Check whether the blank rows belong to any project at all.
- **The project was upgraded:** Find out whether the project behind those rows went through an upgrade.